**How Rust code changes an existing organization resource**

Modifying a federation rule, service account, organization user, workspace, workspace rate limit or workspace member means sending `POST` to that resource's ID path. What comes back has the resource's own type: `FederationRule`, `ServiceAccount`, `OrganizationUser`, `Workspace`, `WorkspaceRateLimit` or `WorkspaceMember`, in that order. A federation rule, for example, is changed at `/v1/organizations/federation_rules/{federation_rule_id}`. On all six resources, the Anthropic Rust SDK calls this method `update`.

```rust
// RuleUpdateParams -> FederationRule
client.organization().federation().rules().update(rule_params).await
// UserUpdateParams -> OrganizationUser
client.organization().users().update(user_params).await
```